**Decision guide: migrating as a redesign or preserving structure**

Anthropic's article on large-scale code migrations with Claude Code, dated July 16, 2026, treats one early choice as chief among the architectural decisions: whether the ported code follows the original structure or is completely redesigned.

**If the structure stays the same,** as in Jarred Sumner's Zig-to-Rust port of Bun, write the rulebook (the translation guide for agents) mainly as lookup tables. Stress-test it in step 2 by comparing two translations of the same file. That test works only here, because the two versions can be compared line by line.

**If the code is redesigned,** as in Mike Krieger's Python-to-TypeScript port, the rulebook is a design document. The equivalent stress test is to attack that document directly with adversarial reviewers and then validate it with a disposable end-to-end run.

**In both cases,** discard the translated files. Step 2 exists to refine the rules, and it is not meant to make incremental progress.

The article's six steps mostly follow Sumner's methodology of reviews and gates at each stage. Krieger, using a similar structure and similar loop workflows, ran the entire migration from start to finish, revised the rules and workflow from what came out, and ran it again. He discarded the output each time until the third run.

Whichever path is chosen, the target language brings requirements that must be met. For Krieger the gap was interfaces and contracts. Python demands no declaration of the object shapes that a function accepts or returns, so identifying the objects actually passed means reading the entire codebase. TypeScript requires a contract such as this one before the function that uses it compiles:

```typescript
interface RunResult { ok: boolean }

interface Handler
{ setup(): void;
run(opts: { retries: number }): Promise<RunResult>;
}
```